For a fashion label's seasonal review, a developer requests one Claude Enterprise project's cloud sessions and charts them by originating product. The chart shows Cowork entries and a blank category, which look like strays.

They can belong there. On the Compliance API remote session list, `project_ids[]` selects projects in the new projects experience, and it returns more than the conversation and threads, whose `product_surface` is `claude_projects`. Scheduled task runs that happen inside the conversation or a thread are included. Most sessions that moved in from a classic project come back as well. Scheduled task runs with their own session can appear if they started on or after November 24, 2026.

Moved-in sessions and standalone runs retain their original `product_surface`, for example `cowork_remote`, or `null` for a run of a Claude Code scheduled task. The chart should label these values and pass through any it doesn't recognize.